Cognition routes work across multiple models, and its CEO Scott Wu gave Anthropic three reasons that Claude models, speaking of them generally, suit the autonomous, long-horizon work of its AI software engineer Devin. The first is following through on long-running tasks. The second is intelligent use of available tools, such as the PR, the commit history, codebase files, and the ability to ask a clarifying question, including knowing when to use a tool at all. The third, which Wu called more subjective, is expanding a two-line task description into the details the user meant.